**Exercise: designing snapshot evals for purchase and merchant caps**

This exercise applies two parts of Anthropic's commerce agents guide (September 2, 2026): its rule on limits and its method for evals.

**Background on limits.** Agents retry, rephrase, and parallelize in ways that people clicking buttons never did. The guide therefore enforces each limit on the resulting state and not on the request, and serializes writes per session. A purchase cap is tested against the cart line as it would be after the write. Merchant changes are checked the same way against caps on price movement, discount depth, restock size, and campaign budget, along with a list of protected fields that no change may touch.

**Background on evals.** A snapshot eval constructs a test state, appends the test user message, and lets the agent run. This works because the model's API is stateless, with output depending on the system prompt, the tools, and the messages array.

**Task 1.** Write a case for a repeated "add two more" on a capped item. *Answer:* the constructed state should already contain the earlier addition. The guide says a case must encode the preconditions of a failure and not only the task.

**Task 2.** Explain the risk of starting every merchant case from an empty history. *Answer:* if a behavior appears only after a busy first turn with several tool calls, or after an earlier contradiction, a clean-state case passes on every config and gives no meaningful data. The guide says most teams fail to test the injected state properly.

**Task 3.** Choose what to grade. *Answer:* grade the final state and the rendered response, including the last write's arguments. In most cases, leave the agent's path ungraded, because the guide considers such cases brittle and restricting.